A solo mobile developer wants AI help producing new screens, but he fears each one will come back with different type and colors. He also doesn't want to give up his own judgment about what looks right.

Juno's team handled this with a written spec. The front end of Juno, an AI health assistant for chronic illness, started in Claude Design. There the team wrote a `design.md` spec covering fonts, structure and colors, which Claude follows when generating new Juno screens. In practice, the team lets Claude draft ten layouts, picks one, and refines it by hand. CEO Marshall Gould described the division of labor: "We like to give Claude some free rein to experiment with what would be good UX and UI, and then, using our own taste, we make it better."